After an AI gave him one wrong answer about a database setting, a backend developer named Kofi stopped consulting it entirely. A month earlier he had accepted everything it said. He has swung from full belief to full rejection, and neither habit has served him well.

The Claude Academy tutorial "Can you trust what AI tells you?" offers an image for his problem. It says that trust in AI is "a dial you turn, not a switch you flip." A switch has two positions, on and off, which is how Kofi has been treating the AI. A dial has a range of settings. Applying the tutorial's idea, Kofi might turn his trust up for a suggested variable name and down for a change to a production database. The video takes 5 minutes to watch.